**Is `["*"]` the right setting if I only want Claude to read websites?**

*I administer Claude Desktop on third-party (3P) and don't want to maintain a list of domains.*

No, it opens more than you need. Setting `allowedEgressHosts` to `["*"]` allows all hosts with no sandbox filtering. Whatever Claude reads, including through connectors, can then be sent to any public host.

For reading public web pages only, use the entry for Web Fetch alone, available in Claude Desktop 20.3155.0 or later:

```json
{ "host": "*", "tools": ["WebFetch"] }
```

That entry lets Web Fetch, the tool that retrieves a URL's contents, open public pages in the Claude tab while keeping those hosts closed to shell commands. A list of only object entries doesn't limit the built-in browser.